Omar runs a study assistant in which students paste a long article, receive a summary from Claude on Amazon Bedrock, and then ask follow-up questions. Each request resends the whole exchange, and he assumes only a single message at a time can be reused.

Prompt caching reaches further than that. A cache point, the marker that tells Claude to cache its work on everything before it, can cover multiple messages, including assistant messages. An entire conversation history can be cached up to that point, as in this Python list:

```python
messages = [
  {"role": "user", "content": [{"text": summarize_request}]},
  {"role": "assistant", "content": [{"text": summary}]},
  {"role": "user", "content": [
    {"text": follow_up},
    {"cachePoint": {"type": "default"}}
  ]}
]
```

The work for all three messages is cached and can be reused. A later request benefits when these messages are resent identically within the cache's 5-minute life.